Which comes first in a Go program that traces its Claude API calls, the tracing setup or the first request? The setup does. Pick out the earliest Anthropic Go SDK call that ought to appear in a trace, and finish the OpenTelemetry registration before the program reaches it. What gets registered is the tracer provider, the source of spans, and the function that registers it is `otel.SetTracerProvider(provider)`.